**Backoff after a refused workload authorization grant**

Backoff is the pause Anthropic takes once an authorization server has refused a grant, the short-lived JWT signed for an agent using a `wag` credential in Claude Managed Agents (beta). During that pause no further grant is sent, and opening a new session does not change this. The normal way to retry a failure is to send the session another message. When a new token is needed immediately, replace the credential: note its values, archive or delete it, and create a new one.